A hackathon participant wants her agent to find its instructions no matter which repository it is asked to work on. She would rather not copy the instruction folder into every new repository, and she asks for the smallest change that achieves this.

The Long-Horizon Coding Agent Demo (anthropics/riv2025-long-horizon-coding-agent-demo, archived and provided as-is) applied a one-line fix in `bedrock_entrypoint.py`:

```python
# In run_agent_background(), in the env setup block:
env['PROJECT_ROOT'] = '/app'
```

`PROJECT_ROOT` tells `claude_code.py` where to look for prompts, and the Docker image holds them at `/app/prompts/`. With the variable set in the subprocess environment, the deployment works whether or not the target repo contains prompts.

LEARNINGS.md still lists a root fix as needed. Either the default in `claude_code.py`, `os.environ.get('PROJECT_ROOT', os.getcwd())`, should fall back to `/app` rather than the working directory, or `bedrock_entrypoint.py` should always set `PROJECT_ROOT` explicitly.